Binder-gauntlet, Anthropic's workflow for designing and checking miniprotein binders in the `life-sciences` repository, supports two routes for its GPU steps. On Route A, a GPU machine, each GPU step is one tool run in the working folder. On Route B, a cluster, each GPU step is one batch job, and the working folder appears as `/work` inside the job. CPU steps run wherever Claude Code runs. Any script written for a step is kept under `jobs/`, with its log beside it.